**Spotted `timeout_seconds` in the input of a `wait` call from Claude. Is it always there, and does it override my maximum?**

It can be missing, and it can only shorten your maximum. The wait tool (`wait_20261101`) belongs to async tools on the Messages API. Your application holds the call, leaving it unanswered until a background result arrives or a limit passes. Anthropic's Python loop picks the limit this way:

```python
MAX_WAIT_SECONDS = 600
limit = 0
if all(call.name == "wait" for call in calls):
    timeouts = [call.input.get("timeout_seconds") for call in calls]
    limit = min([MAX_WAIT_SECONDS, *(t for t in timeouts if isinstance(t, int))])
```

Missing or non-integer values are ignored, so the cap applies if no valid value remains. The hold happens only when every call in the response is `wait`. With any other tool call present, the limit stays 0 and all calls, `wait` included, are answered right away.